**I've always treated ZDR as endpoint-level: Messages API in, everything else out. I'm about to turn on code execution. Still fine?**

That model is too coarse, and code execution is a case where it fails. Legacy zero data retention (Legacy ZDR) applies to the Claude Messages and Token Counting APIs, but only for features that Anthropic's feature eligibility table lists as eligible. A feature marked "No" in the table is excluded even though its requests go to `/v1/messages`, and code execution is one of those.

Coverage therefore depends on what a request uses, along with where it is sent. Before adding a feature to a Messages API call, look up its row in the table.